**Figures still visible on a locked iPad**

Noor sells ceramics at weekend markets. She put a small Claude-made tile with the day's takings on her iPad Lock Screen and expected the amount to be masked while the device was locked. It shows in full.

With widgets made in Claude for iOS, in beta on the Pro, Max, and Ultra plans, hiding takes two parts. Claude tries to mark values such as money, health, and messages as private. iOS then hides the marked values on a locked device, but only if Lock Screen Widgets is turned off in Settings > Face ID & Passcode.

Noor should turn that setting off. She should also lock the iPad and check the result, because Claude can miss some values when marking them private.